On a whiteboard, the developer of a wedding-photography studio tool lists four moments in each photographer's account: signing up, linking a chat workspace, renewing that link, and leaving. She wants to know which call covers each one for the assistant that acts on their behalf.

Vaults in Claude Managed Agents store the credentials an agent uses for MCP tool servers, and the PHP SDK groups their calls under `$client->beta->vaults`. At sign-up, `create` makes a vault. Linking a workspace is `credentials->create`, which adds a credential inside the vault. Renewal is `credentials->update`, which rotates that credential. When the photographer leaves, `archive` takes the vault's ID.

```php
$vault = $client->beta->vaults->create(displayName: 'Alice', metadata: ['external_user_id' => 'usr_abc123']);

// add:    $client->beta->vaults->credentials->create(...)
// rotate: $client->beta->vaults->credentials->update(...)

$client->beta->vaults->archive($vault->id);
```